**The Life of a Chat Request to Claude on Vertex AI**

A chat application built on Claude through Google Cloud's Vertex AI handles each user message in five steps. The full cycle takes seconds, and knowing it helps a developer architect the system and find where a bug lives.

1. **Request to Server.** The web or mobile app sends the user's text, such as "What is quantum computing?", to a server that the developer controls and secures. The app never calls Vertex itself, because API requests need secret credentials and anything placed in client code is visible to anyone.
2. **Request to Vertex.** The server, acting as a secure intermediary, sends the API request on to Vertex.
3. **Model Processing.** Claude works through four stages in order: Tokenization, Embedding, Contextualization and Generation. Tokenization splits the input into small chunks called tokens, and Generation produces the reply.
4. **Response to Server.** When generation is complete, Vertex returns three things: the message, which is the generated text; the usage, which counts input and output tokens; and the stop reason, which says why the model stopped generating.
5. **Response to Client.** The server forwards the generated text to the app, where it appears in the chat interface.

The server sits on both the outbound and the return path. On the way out it holds the credentials. On the way back it receives the usage counts and the stop reason, the metadata that lets a developer monitor consumption and understand the model's behavior.